**I searched the whole repo for a stray short-lived cache marker and found none**

*Our research assistant on the Claude API uses web search. Every `cache_control` we set has `"ttl": "1h"`, yet `ephemeral_5m_input_tokens` is above zero. Did someone sneak a marker in, or is usage misreported?*

Web search accounts for it. It is a server tool, and Claude prompt caching stores server tool results automatically, without a marker from you. Those automatic writes are what appear under `ephemeral_5m_input_tokens`, the field inside `usage.cache_creation` that counts tokens written with a 5-minute lifetime. Writes that your own 1-hour markers produce are counted separately, in `ephemeral_1h_input_tokens`. So when unrequested 5-minute writes show up in responses that involve server tools such as web search, automatic caching of the tool results is the explanation.